**Am I right that the alts brief marks a fund's valuation as stale somewhere around the 100-day point?**

That's right. The alts-brief skill in Anthropic's Claude for Financial Advisors plugin tells Claude to flag any position whose as-of date is older than about 100 days. The skill notes that the net asset values (NAVs) of private funds typically lag a full quarter. The stale-data flag tells the advisor that the number isn't current, so an old NAV is not read as a sign that nothing has changed in the fund.